**Why little of the initiation report is newly written**

Only 10-20% of the report assembled by Anthropic's initiating-coverage skill is original writing, namely the investment thesis, projection assumptions and scenario analysis. Another 30-40% comes from tables extracted from Task 2/3 data with interpretation written around them, and 40-50% is Task 1 research moved into Word and illustrated with charts. The stated aims: no rewriting of 6-8K words that are already good, quality maintained, effort spent on quantitative interpretation and the thesis, and real files handled programmatically. The Task 5 reference in anthropics/financial-services names this plan the Content Reuse Strategy.